The contents of a Claude Platform user profile come from two places. The developer supplies whatever details it chooses about the end customer, the person or company using Claude through the developer's product. Anthropic may add a program status or an enforcement status. Nothing else is stored in the profile, and in particular it holds no conversation content.